**Transcripts from Excel, PowerPoint, Word, Outlook, and Claude Science**

Conversations with Claude for Microsoft 365 inside Excel, PowerPoint, Word, or Outlook became retrievable as transcripts on August 26, 2026, as did Claude Science sessions. No new credential was needed: a Claude Enterprise organization used the Compliance Access Key it already had, with the `read:compliance_user_data` scope. To separate the two, match the prefix `office_agents` for Microsoft 365 and the exact value `claude_science` for Claude Science in `product_surface`. Both arrived in beta through the local session endpoints of the Compliance API.